A company operates a security-analysis workbench built on the Claude API. One of its customers, a security consultancy, writes in to say that it wants to use Anthropic's Cyber Verification Program while continuing to work inside the workbench. The support engineer isn't sure what to send back.

The consultancy is an end customer: a customer that uses Claude through another organization's product or platform. When an end customer wants to use an Anthropic program, such as the Cyber Verification Program, through an organization's platform, the organization sends that end customer a link to the Verification Portal.

So the workbench company replies with a Verification Portal link. This is one of the tasks related to user profiles, the feature that lets Anthropic tell each end customer's API traffic apart from the organization's own usage and from other end customers' traffic.